**How to run a portfolio AI scan with `ai-readiness`**

This guide covers the `ai-readiness` slash command, which ships in the private-equity vertical plugin of anthropics/financial-services, Anthropic's GitHub repository of agents, skills and data connectors for financial-services work. Its definition lives at `plugins/vertical-plugins/private-equity/commands/ai-readiness.md`, and its job is to look across a portfolio for the AI opportunities with the highest leverage.

**Step 1: Decide what to pass in.** The command accepts one of two kinds of argument.

- If the quarterly materials already sit in a folder, give the path to that folder.
- If you know which companies you want covered, give their names as a list.
- If you give neither, the command's instructions have Claude ask you two things: which companies to include, and their latest quarterly materials.

**Step 2: Know what the command sets in motion.** It tells Claude to load the `ai-readiness` skill and then scan the portfolio companies for AI leverage.

**Step 3: Look for three things in the scan.**

1. Each company faces its own go / no-go gate, meaning a decision to proceed or not.
2. Quick wins are ordered by EBITDA impact across the portfolio. EBITDA stands for earnings before interest, taxes, depreciation and amortization.
3. Replays are covered as well, which the command describes as hitting multiple companies at once.

**Step 4: Verify the result.** According to the repository's README, its agents draft analyst work product for review by a qualified professional and do not make investment recommendations. You are responsible for verifying outputs and for compliance with the laws and regulations that apply to your firm.